Server-side context editing and server-side compaction share a property that matters on Claude models with preserved thinking, such as Claude Sonnet 5.5: neither counts as rewriting a tool result. A client-side prune, where application code edits old tool results, does rewrite them. Server-side compaction is therefore the one to use in place of a prune. It is not a guarantee of success, because turns kept after the compaction's summary have their own rules for sending back or removing thinking, and the request can still fail.